Storage for risk detection reviews in self-hosted Claude Managed Agents is your own database. A review comes from Claude examining an agent session for risky behavior, and it outlasts that session: if you delete the session, the review stays. The risk detection data handling details cover this topic further.